`x-api-key` is the header that carries your Compliance API key on a consistency proof request to the Access Transparency transparency log (beta). A consistency proof shows that the latest signed checkpoint extends an earlier one that you kept. In this `curl` command, the key comes from an environment variable and the earlier checkpoint had tree size 1180:

```bash
curl --fail-with-body -sS -G \
  "https://api.anthropic.com/v1/compliance/transparency_log/consistency" \
  --data-urlencode "from=1180" \
  -H "x-api-key: $ANTHROPIC_COMPLIANCE_ACCESS_KEY" \
  -H "anthropic-version: 2026-10-21"
```